Computer use reliability depends partly on the software Claude is asked to operate. With the computer use tool, which provides screenshot, mouse, and keyboard control of a desktop, reliability might be lower in niche applications or when several applications are in play at once. Claude, on supported models such as Claude Opus 5.5, might also make mistakes or hallucinate when selecting tools, or take unexpected actions to solve a problem. Prompt the model carefully when the task you request is complex.